# Effort on Claude Fable 5.2: what the setting controls

Effort is the Claude API setting that decides how hard Claude Fable 5.2 works on a request. It governs four things at once: how much the model thinks, how many tool calls it makes, how long a turn takes, and how many tokens it uses. Five levels exist, in rising order: `low`, `medium`, `high`, `xhigh`, and `max`. The effort level and the prompt should be tuned together.

On the Claude API, Claude Fable 5.2 defaults to `high`, and `high` is also the recommended place to begin. A developer moves up or down from that level according to results on the application's own evals.

Most of the capability gain in Claude Fable 5.2 has arrived by the time effort reaches `high`. Going from `medium` to `high` raised scores on most of the coding and knowledge-work evaluations that Anthropic tracks, at the price of more tokens and more time. An application whose evals hold steady at `medium` should therefore run at `medium`. Beyond `high`, improvements are uneven and depend on the task.

The order of the levels is the same across Claude models, but the quantity of thinking behind a given level can differ from one model to another. A setting tuned on Claude Fable 5.1 or Claude Opus 5.5 should not be copied to Claude Fable 5.2. The effort sweep, meaning a run of the evals across effort levels, has to be repeated on the new model.

One property lies mostly outside the reach of effort. The length of Claude Fable 5.2's assistant turn responses changes little with the level, so reply length and tone are adjusted through prompting.